`client.beta.organization.spend_limits.effective.list` in the Python SDK can be narrowed with `user_ids`, but the Claude Enterprise Spend Limits API has no server-side filter on how much of a cap has been used. Each row brings `period_to_date_spend` and `amount`, and the comparison against a threshold such as 80 percent is left to your code. This loop handles positive caps, and a `"0"` cap counts as at-limit separately:

```python
from decimal import Decimal

effective_limits = client.beta.organization.spend_limits.effective.list(
    user_ids=["user_01AbCdEfGh", "user_01JkLmNoPq"], limit=100
)
for row in effective_limits:
    if row.scope.type == "user" and row.amount and Decimal(row.amount) > 0:
        if Decimal(row.period_to_date_spend) / Decimal(row.amount) >= Decimal("0.8"):
            print(row.scope.user_id)
```